**Q: `rbac_group_owner_access_unconfirmed` sounds like a temporary glitch. Should I retry the invite with backoff?**

No, retrying the same request will not help. The Create Invite endpoint of the Claude API (`POST /v1/organizations/invites`) returns this code with HTTP status 400 when it could not finish checking whether an RBAC (role-based access control) group in the request grants owner access. Because the check was incomplete, the API made no change.

The check exists because the API does not add members to a group that grants owner access, either directly or through an invite. When it confirms that a group does grant owner access, the code is `rbac_group_grants_owner_access` instead. In both cases, make the change in the organization's admin settings in Claude, and exclude these codes from your retry logic.